Thinking is on by default for Claude Opus 5 in the Claude API. It can be turned off only when effort is `high` or below, using this setting:

```text
thinking: {"type": "disabled"}
```

The effort levels `xhigh` and `max` do not accept it. A Claude Opus 5 request that pairs disabled thinking with either of those two levels returns a 400 error.